An organization service key is a credential that isn't tied to any member of the organization. A Claude Code session that uses one doesn't receive server-managed settings, the configuration that Owners on Claude for Teams and Claude for Enterprise plans set in the claude.ai console. Claude Tag sessions in Slack channels are one example of sessions left out for this reason.